Effort, the Claude API parameter that sets how deeply Claude Fable 5.2 thinks, can take any of five levels on this model: `low`, `medium`, `high`, `xhigh`, and `max`. None of the five is excluded. When a request leaves effort unset, the API uses `high`. That level is also where Anthropic recommends beginning with Claude Fable 5.2 (`claude-fable-5-2`), since the bulk of the model's improvement in capability is already there at `high`.